**Tool search and the MCP connector**

The tool search tool (`tool_search`) makes thousands of tools workable by discovering and loading them on demand. The MCP connector connects the Messages API to remote Model Context Protocol (MCP) servers, and you don't need a separate MCP client. Both are grouped with the server tools of the Claude API, which run on Anthropic's infrastructure with no handler code in your application.